**Alternatives to pre-warming**

*Traffic to our Claude API tool comes in bursts with lulls between. Pre-warming feels clumsy. Is it the only fix for that first slow call?*

Two other options cover the same gap. You can choose a longer cache duration (the TTL, or how long a cached prefix lasts), or use keep-alives. Like pre-warming, both are aimed at the first request after a quiet spell. None of the three is free: a longer TTL, keep-alives and pre-warming are all billed. Check current durations and prices, then list each option's cost beside the seconds it saves before choosing one.